**Q: Nutshell CRM for Claude: 11 tools, correct? Names?**

Correct. The Nutshell CRM listing on the Claude marketplace, which connects Claude to a Nutshell CRM account, shows 11 tools. Six of them carry the `nutshell_` prefix:

- `nutshell_events`
- `nutshell_leads_report`
- `nutshell_list_entity`
- `nutshell_list_entity_field_info`
- `nutshell_list_entity_from_saved_filter`
- `nutshell_saved_filter`

Three more begin with `get_`:

- `get_entity_custom_fields`
- `get_individual_entities`
- `get_user`

The remaining two have single-word names, `fetch` and `search`. The listing gives these tools by name only. It describes the integration as a whole as a way to search leads, contacts and companies, pull sales reports and review deal timelines from the chat.